**Q: I switched off "Respond in all channels," which I thought silenced Claude everywhere, but it still answers in a channel from our old pilot. Why?**

That switch sets the default for Claude Tag, the Claude app for Slack. It is at the top of the **General** tab under **Claude's access > Channels > Slack** in `claude.ai/admin-settings/claude-tag`. A workspace's or channel's own **Enable Claude Tag** setting takes precedence over the **Slack** page, so anything switched on during an earlier pilot keeps Claude active. On the **Channels** tab, open the page of each workspace and channel that has its own setting, and click **Use inherited setting** under its switch. Only an Owner or a Claude Tag admin can change these switches, and the per-channel on/off setting is an Enterprise plan feature.